A regional subsidiary of a food distributor has its own Claude Enterprise organization, linked to the parent company's organization. The subsidiary's IT lead wants to pull her team's Claude chats and files into a reporting tool, and she is drafting a request to her local leadership. Colleagues at two sister subsidiaries plan to send their own requests.

All three want the Claude Compliance API, which retrieves activity feed events, chat data, and file content programmatically, and one request is enough. When an organization is linked to a parent organization, the parent organization's Primary Owner enables the Compliance API. That setting then applies to every linked organization, so her subsidiary and both sisters are covered together. One variation matters: if the parent is enrolled in Centralized Management, a parent Owner turns the API on at admin.claude.com > API keys.